**Q: Experienced Terraform user here. Anything unusual about `review_expiry_days` in the Enterprise Frontier Safeguards S3 file before I wire it into CI?**

Watch for two behaviors. In the Amazon S3 setup for Enterprise Frontier Safeguards (in beta), `review_expiry_days` (`ReviewExpiryDays` in CloudFormation) is the number of days after which Safety Case files and your team's responses expire.

First, you have to pass it on every apply. An apply without it goes back to the default of 2,555 days, so make sure each CI job supplies your value.

Second, a new number also applies to files already in the bucket. Lowering it can expire older files and remove earlier versions. If you chose a value above 2,555, an apply that omits the variable lowers it back to the default.